**The context cost of upfront MCP tools**

Every MCP tool that Claude Code loads upfront takes context away from the conversation itself. Tool search is on by default and defers MCP tools until Claude needs them. A tool that Claude uses on each turn is the case where skipping the search step makes sense. Keep that group small when you decide which servers to exempt from deferral. The setting that grants the exemption is `"alwaysLoad": true` in the server's configuration.